The flags `--add-dir` and `--settings` each gained a counterpart in the options type of the Python Claude Code SDK, the library now called the Claude Agent SDK. For `--add-dir`, version 0.0.19 added `ClaudeCodeOptions.add_dirs`; for `--settings`, version 0.0.18 had already added `ClaudeCodeOptions.settings`. Readers of older code should note that since 0.1.0 the options type itself goes by `ClaudeAgentOptions`.